**The `pairing` and `allowlist` policies of the Claude Code Telegram plugin**

`pairing` is the default access policy of Anthropic's Telegram plugin for Claude Code, and its purpose is to capture user IDs. Once the user is paired, the plugin's README recommends moving to the `allowlist` policy so that strangers don't get pairing-code replies. The user can ask Claude to make the change or run the command directly:

```
/telegram:access policy allowlist
```